**`bedrock:GetInferenceProfile`**

`bedrock:GetInferenceProfile` is one of the four Bedrock actions in the IAM policy for Claude Code on Amazon Bedrock. With it, Claude Code can take an application inference profile ARN and resolve it to the foundation model that backs the profile. Claude Code then uses the resolved model to select the correct request shape. When the permission is absent, requests still succeed after one automatic retry with the alternate shape.